**Why a long uncached prompt delays the start of a response**

When a Claude API response is slow to begin, look at how much input the call sends without reading it from the prompt cache. Each such token lengthens the delay before output starts. The penalty also recurs: in an agent loop making ten calls, uncached text included in all ten slows the start of all ten responses. The measurement that captures this delay is time to first token, abbreviated TTFT.